**Once we turn on address restrictions in the Claude Console, a stolen API key is useless everywhere, yes?**

That overstates it. The feature is the IP allowlist, released in beta in the Claude Console on November 5, 2026 and set up per organization. It refused requests that came from addresses not on your list, which limited where a leaked API key could be used.

Two limits follow from that description. The refusal applied to covered services, so check which services are covered before relying on it. It also targeted unlisted addresses only, so it did not refuse a request from an address on the list.

An organization could add up to 1,000 entries, made up of IPv4 addresses, IPv6 addresses, or CIDR ranges.